The primary owner of a film-production company's Claude Enterprise organization agrees to create a key for a developer's reporting tool. He intends to click through the form in claude.ai now and look the value up again on Monday, when the developer is back.

Waiting would lose the value. The secret of an Enterprise Admin API key, the credential for managing and reporting on a Claude Enterprise organization, is displayed in full only once, at creation. He should copy it right after clicking **Create** and store it in the company's secrets manager, where the tool's deployment can pick it up.

The secret starts with `sk-ant-api01-`, so he can check that what he pasted begins with that prefix. The developer then sends it in the `Authorization` header as `Bearer <credential>`, or in the `x-api-key` header.